**I thought `alwaysStartWithDefaultModel` made Claude Desktop forget everything a user picks. So why did a non-default model come back at the effort level I chose yesterday?**

That's expected in Claude Desktop 19.56994.0 or later. In Claude Desktop on third-party (3P), setting `alwaysStartWithDefaultModel` to `true` starts each new chat, task, and Code session on the default model at its starting effort level. An effort level picked for the default model lasts only for that conversation or session. Other models are handled differently in those versions: Claude Desktop remembers the effort level that you pick for any model other than the default, and uses it the next time you pick that model.